A fraud-review agent that keeps a human in the loop and uses MongoDB Atlas as both its system of record and its audit backbone is built from start to finish in one of the Claude Managed Agents cookbooks. The same notebook offers vector, full-text, hybrid and graph retrieval as four patterns that a developer can lift out and reuse as building blocks. It is named `CMA_with_mongodb_atlas.ipynb` and lives in the `anthropics/claude-cookbooks` repository.